**Scripts and their route to files, network and credentials**

A script in a Claude Managed Agents session with async tools (beta, header `managed-agents-2026-04-01`) has one route to files, the network and credentials, which is making calls. Tools belong inside scripts: a tool that the agent calls outside a script doesn't run, produces no event, and returns an error to the agent. Calling a tool that the session lacks, such as a removed one, ends the same way, whether the agent or a script makes the call. A call to a tool of an MCP server that the API couldn't use also fails, although it can have events.